**Am I right that Millennium's Claude-based risk analyst remembers things over time instead of starting fresh each day?**

Yes. Anthropic's August 2026 account of the project says the digital risk analyst it is co-developing with Millennium retains and recalls information over time. It applies reasoning capabilities to help explain daily risk changes. Its findings are not the final word, though: after the analyst produces them, Millennium's human risk managers validate and enrich those findings.